AdisInsight is a plugin listed in the Claude marketplace on claude.com. It is an MCP server, and it comes from Springer Nature. The intelligence it provides falls into three areas: the drug development pipeline, clinical trials, and deals. Its marketplace page describes it as "AdisInsight MCP server by Springer Nature for drug development pipeline, clinical trials, and deals intelligence" and carries an "Add to Claude" link.